**Before I set `inference.gateway.streaming: true` on self-hosted Claude Managed Agents, which extra route does my gateway need to handle?**

That depends on `inference.gateway.format`. Turning on `inference.gateway.streaming` (`CMA_INFERENCE__GATEWAY__STREAMING`) makes the server send the format's streamed call, so replies arrive as the model produces them. The server derives the streamed address from `inference.gateway.url`:

- With `bedrock-invoke`, it appends `-with-response-stream` to the same URL.
- With `vertex-raw-predict`, it puts `:streamRawPredict` in place of `:rawPredict`. Leave `:rawPredict` in `inference.gateway.url`.

Both of those formats default to `false`, so you have to opt in. With `anthropic-messages` the default is already `true`. The setting applies only with `inference.provider: gateway`.